**From no sandbox to a verified sandbox in Claude Code**

Two decisions and one check take Claude Code from unrestricted shell commands to restricted ones. You decide between two sandbox modes, and you decide whether sandboxing applies to one project or across projects. The check is a pair of commands that should fail, run by Claude in the Manual permission mode from a project folder other than your home folder:

```bash
touch ~/sandbox-probe
curl --noproxy '*' https://example.com
```

Choose **No** if Claude asks to rerun either one unsandboxed. These steps make up the setup of Bash sandboxing.